# Design note: how Claude message threads handle data

Message threads are a beta Messages API feature in which the server keeps a conversation between turns, so the client uploads only new messages. A request uses one when it calls `/v1/messages` with the `thread` parameter. Because state stays on the server between requests, threads have their own data handling terms.

## What is kept, and how

A thread's contents are the conversation, the system prompt, and the tools. The API keeps them in memory under encryption with a server-managed key. They are never written to durable storage. A thread also holds a fingerprint of its fixed fields, used to check later requests, and it holds files by reference, so every file the conversation uses must remain available while the thread is in use.

## How long it lasts

Deletion happens no more than 1 hour after the thread's last use. That hour is an upper limit measured from the last use, and there is no API to delete a thread directly.

## Eligibility

| Program | Requests with `thread` |
| --- | --- |
| Zero data retention (ZDR) | Not eligible |
| HIPAA | Not eligible |

In-memory, encrypted storage does not make threads ZDR eligible. An organization that uses them, however, keeps its use of other ZDR eligible features unaffected.

The HIPAA status shows up at request time. Threads don't support organizations with HIPAA readiness enabled, and when such a request is rejected with a 400 error and the code `thread_unsupported_request`, `error.details.unsupported` can hold the value `hipaa`. The remedy is to send the full conversation without `thread`.